**ID token validation is code that your app supplies**

ID token validation is Step 4 of Sign in with Claude, a Beta Service whose endpoints, parameters and behavior can change. The ID token is a JSON Web Token (JWT) that holds claims about the user and is signed by Anthropic. Anthropic's sample code for the flow doesn't include this step, so each app implements it. The back end first has a JWT library verify the signature. It then examines the `iss`, `aud`, `exp` and `nonce` claims and rejects the token if any one of them fails.